`git pull --rebase` comes before `git push` in the lockfile step of a GitHub Actions workflow for `ant apply`, the `ant` CLI command that syncs Claude API resources with files. `main` can advance while the apply runs, and a plain push would then be rejected. The step exits early when `claude-lock.json` is unchanged:

```bash
git diff --quiet claude-lock.json && exit 0
git commit -am "Update claude-lock.json [skip ci]"
git pull --rebase
git push
```

These commands commit only a lockfile that Git already tracks. Apply once locally and commit `claude-lock.json` before enabling the workflow.